**The MCP task primitive versus resource-based tracking**

The task primitive, as proposed for the Model Context Protocol (MCP) in SEP-1686 (created 2025-10-20), was a standardized, protocol-level way to follow long-running operations. The proposal offered it as an alternative to resource-based tracking, where a server exposes an operation's status through an MCP resource. Tasks carried consistent semantics, so any client could use them without the host application learning each server's conventions. SEP-1686 did not forbid the resource approach: servers that preferred it or already used it could continue. The proposal is a historical record, and the current MCP specification is authoritative.